A travel booking agent computes a fare quote, but the message carrying it back to Claude sometimes fails. The developer's wrapper retries everything forever, even for archived conversations. In Claude Managed Agents, the Python reference tool loop (`anthropic` 2.19.0+, Python 3.11+) sorts send failures by status:

```python
import asyncio
from anthropic import APIError, AsyncAnthropic

sessions = AsyncAnthropic(max_retries=10).beta.sessions

async def send(event) -> None:
    while True:
        try:
            await sessions.events.send(session.id, events=[event])
            return
        except APIError as error:
            status = getattr(error, "status_code", None) or 500
            if status in (401, 403):
                raise
            if status < 500 and status not in (408, 409, 429):
                return
            await asyncio.sleep(10)
```

A 401 or 403 is raised again. Other statuses below 500 drop the event, since repeating cannot change the answer; an archived session is one example. The exceptions are 408, 409 and 429, which are retried like 5xx errors. An error lacking a status code counts as 500. Retries come every 10 seconds until one succeeds.